A smart-home controller written in JavaScript lets Claude operate lights through a tool on the Claude API. To find the room, the code searches the raw JSON text of the tool input, the arguments Claude supplies, for `upstairs/bedroom`. The developer wants this to keep working when the app changes model versions.

Raw string matching on serialized input should never be used, because Unicode and forward-slash escaping differs between Claude model versions. The reliable method is to parse first, with `JSON.parse()` in JavaScript or `json.loads()` in Python, and then check the decoded value:

```javascript
const raw = '{"room": "upstairs\\/bedroom"}';

console.log(raw.includes("upstairs/bedroom"));  // false

const input = JSON.parse(raw);
console.log(input.room === "upstairs/bedroom"); // true
```

Parsing turns the escaped slash back into a plain one, so the controller finds the room whichever way the text was escaped.